**Worked example: matching Era Context's stated uses to its tool names**

The Claude marketplace listing for the Era Context plugin describes it as a secure place to manage finances. It says a user can set up automations, fix overspending, figure out their portfolio, or tell Claude a goal and get their full financial life in context. The listing does not assign tools to these uses, so the matches below rest on the wording of the tool names alone.

*Setting up automations.* One name contains the word automation: `transactions__manage_automation_rules`. It shares the transactions prefix with `transactions__manage_transaction_tags`, `transactions__list_transactions`, `transactions__list_recurring_charges` and `transactions__list_spending_categories`.

*Fixing overspending.* Three insights tools name spending directly: `insights__analyze_spending`, `insights__compare_spending_periods` and `insights__forecast_spending`. The group is completed by `insights__get_cash_flow` and `insights__get_daily_financial_summary`.

*Telling Claude a goal and getting one's finances in context.* The word context appears in `knowledge__get_financial_context_and_overview`, one of eight knowledge tools. Three of its neighbors carry memory verbs: `knowledge__remember`, `knowledge__forget` and `knowledge__recall_history`. Another three concern questions: `knowledge__get_pending_questions`, `knowledge__defer_question` and `knowledge__show_question_ui`. The eighth is `knowledge__confirm_or_reject_inference`.

*Figuring out a portfolio.* This use has no match by wording, because none of the plugin's tool names includes the word portfolio.

The exercise yields direct word matches for three of the four stated uses. Automations points to the transactions group, overspending to the insights group and context to the knowledge group.